**Hi! My Java backend and our PHP site both start long jobs for Claude. How does each one say "started, result coming later"?**

Each answers the tool call with a `tool_result` whose status is running. This is the async tools feature of the Claude Messages API: Claude continues working, and you send the final result for that call afterward.

In Java, chain this onto `ToolResultBlockParam.builder()`:

```java
.status(ToolResultBlockParam.Status.RUNNING)
```

In PHP, pass this named argument to `ToolResultBlockParam::with(...)`:

```php
status: Status::RUNNING
```

The PHP `Status` here is `Anthropic\Messages\ToolResultBlockParam\Status`, so import that one. Both applications must also declare the wait tool in `tools`, and neither may put `is_error` on a block that carries `status`.